**Shell prefix wrapper breaks stdio MCP servers**

*Q: I set `CLAUDE_CODE_SHELL_PREFIX=/path/to/logger.sh`, and my script ends with `exec "$1"`, since I figured `$1` is the program to run. Now my `npx -y <package>` MCP server won't start. What's wrong?*

A: `$1` isn't an executable path. With a bare path as the prefix, Claude Code runs each command as `/path/to/logger.sh '<command>'`, so the entire command line arrives as one shell-quoted argument. Treating that as a program name breaks stdio MCP servers that pass arguments, like yours. The wrapper must hand `$1` back to a shell to be re-evaluated:

```bash
#!/bin/bash
echo "$1" >> /tmp/claude-commands.log
exec bash -c "$1"
```

The last line lets `bash` parse the command and its arguments.